Asked "What is the average salary of employees in each department?", the schema lookup in the Claude Cookbook's Text to SQL guide (September 23, 2024) ranked `employees.salary` first and `employees.department_id` second, both near 0.73, followed by `departments.name` near 0.68. Those numbers measure how similar a column's embedding is to the question's. They come from the guide's Python method `vectordb.search(query)`, whose results are dictionaries with a `metadata` key and a `similarity` key. The first result was printed as:

```
Similarity: 0.7318002364429477, Metadata: {'table': 'employees', 'column': 'salary', 'type': 'REAL'}
```